# How to give eval cases the tools they need in Claude Code

`claude plugin eval` (Claude Code v2.1.269 or later) runs a plugin's existing suite of test cases. Its target picks the plugin and cases, other options set run count, models, cost and output, and `--allow-tools` supplies any tool outside the read-only set. These steps cover that last part.

1. **Find what is already covered.** No grant is needed for read-only tools that a case names in its `allowed_tools` field, provided they come from this list: `Read`, `Glob`, `Grep`, `Skill`, `Agent`, `TodoWrite`, `TaskCreate`, `TaskGet`, `TaskList`, `TaskUpdate` and `TaskStop`. Mocked MCP tools, which answer from a file instead of a real server, are pre-approved too.

2. **Grant the rest.** `Bash`, `Write`, `Edit`, `WebFetch` and `WebSearch` must be passed to `--allow-tools`. The grant covers every case in the run. This command allows file creation, file edits and shell commands beginning with `npm test`:

   ```bash
   claude plugin eval . --allow-tools Write Edit "Bash(npm test *)"
   ```

   Any `Bash` grant requires a working sandbox backend on the machine.

3. **Read the progress output.** An eval run never pauses for a permission prompt. A built-in tool that lacks its grant is taken out of the session, and if a case asked for it, the output marks it `not granted`. Add the missing grant and run again.

4. **Check whether the plugin includes a mod.** A grant is not an absolute limit: a mod in the plugin can allow a call that exceeds what you granted, unless Claude Code's built-in guard blocks that call.